During code review on a Ruby app that writes gallery captions for event photographers, a teammate suggests renaming `AWSClient` to `AwsClient` so that it matches the team's capitalization style. The suggestion would break the app.

In the Ruby SDK, the class for Claude Platform on AWS (Anthropic-operated access to Claude with AWS authentication and billing) is `Anthropic::AWSClient`. `AWS` is in capitals, and `AwsClient` raises a `NameError`. Two gems are needed:

```bash
gem install anthropic aws-sdk-core
```

The region and Claude workspace ID can be passed as keyword arguments or read from the environment:

```ruby
client = Anthropic::AWSClient.new(aws_region: "...", workspace_id: "...")

# with AWS_REGION and ANTHROPIC_AWS_WORKSPACE_ID set:
client = Anthropic::AWSClient.new
```

One of the two routes must supply both values, because there is no default for either. The client then behaves like the first-party one and takes bare model IDs such as `claude-opus-5-6`.